An architect at a company selling scheduling software serves many customer organizations from one backend. Zoom events arrive for all of them, and each must be handled with the right customer's credentials.

The partner-built Zoom plugin in anthropics/knowledge-work-plugins covers this in its rivet-sdk skill as the multi-tenant event router; a tenant is one of the customers sharing the service. The design uses one or more Rivet modules together with external token and state stores. Its flow has four steps:

1. Receive the webhook.
2. Resolve the tenant and token context.
3. Execute the routed API action.
4. Persist audit and retry state.

The stores are external for a reason that the skill lists among its risks: with only an in-memory token store, tokens are lost on restart. Tenant resolution comes before the API action, and the audit and retry record follows it.